**When a newer view of my MCP App takes over Claude's side panel, is the old one just gone?**

An old view that supports `inline` isn't gone: it returns to the conversation, and the `displayMode` in its host context becomes `inline`. This comes up because Claude opens a new view, meaning a rendered instance of the app's UI, for each new tool call. A new view that supports `fullscreen` can replace one that is open in the side panel or full screen. The replaced view may hold outdated data, so write your app to stop an older view from acting on it.